The intern's last day at a community radio station was Friday. By Saturday the unattended script that writes playlist blurbs with Claude had quit working, though nobody had touched its code.

He had set it up with a personal key. On Claude Platform, a personal Developer API key acts as the person who owns it, with that person's roles, and it stops working when the owner leaves the organization or is removed from it. That suits a tool that one person runs, and it's a bad match for a job the whole station relies on.

A service account key is the replacement. It acts as a service account, so a single departure doesn't disable it, and it stops working when that service account is archived. An organization admin creates it in the Claude Console by setting **Linked account** to the service account.